An engineer watching the cost of a long mathematics run notices that new questions are still being sent out after the rounds have ended. She wants to know why, and whether there is a limit.

In the math-proof plugin's `siege` skill for Claude Code, the judge sub-agent may write targeted deep-reasoning queries during both the draft step and the refine steps, which write and then revise `proof.md`. Their purpose is to settle a load-bearing point or gap in the argument. Each is saved as the next unused `DIR/extra_q{k}.md` file in the run directory DIR. Two limits apply: the judge may write at most 3 in a step, and none once `DIR/extra_q10.md` exists. The judge must also say in its reply that it wrote them.